Changing the role of a service account that is already an explicit member of a workspace can be done by adding it again. Send the Claude API the same `service_account_id` with a different `workspace_role`, and the new value takes the place of the old one. The endpoint with this replacing behavior is the one used for the first add, `POST /v1/organizations/workspaces/{workspace_id}/service_accounts`, named Create Service Account Workspace Member.